Two details deserve care when preparing a proxy or gateway for the Claude API's new certificates. The fix has to be applied to the connections that the proxy or gateway makes outward. And older TLS versions and curves must not be switched off along the way, as doing so can cause connections to fail. The fix itself, needed when a handshake with a P-384 host fails, is to turn on either TLS 1.3, the recommended option, or the curve called `secp384r1` (P-384).